A `400` comes back each time a developer at a pet-sitting marketplace saves an agent that should look up sitter availability. The message follows this pattern, with the actual host in place of `{host}`:

```
MCP server URL host "{host}" is not allowed
```

In self-hosted Claude Managed Agents, this error means the host of the agent's Model Context Protocol (MCP) server, which provides its tools, is missing from the allowlist. The host must be allowed before the agent is saved.

He adds the exact hostname to `mcp.allowed_hostnames` in the settings file. The availability tools share a host with other services, so the entry includes the port:

```yaml
mcp:
  allowed_hostnames:
    - mcp.example.com:443
```

A parent domain would not do, because a hostname doesn't cover its subdomains. He applies the change and then saves the agent again.